The backend of a car-rental assistant on Claude Mythos 5.1 queues operator notes such as "compact cars are sold out" and inserts them wherever the chat array happens to end. Sometimes the array is empty, and sometimes it ends with an ordinary reply from the model.

The Claude API restricts where a mid-conversation `role: "system"` message may sit:

1. It cannot be `messages[0]`; the initial prompt goes in top-level `system`.
2. The message before it must be a `user` message, or an `assistant` message ending in server-tool use.
3. It must be the last entry in `messages`, or an `assistant` turn must follow it.

So the backend holds each note until the renter speaks, then appends it:

```json
"messages": [
  {"role": "user", "content": "Anything small for Saturday?"},
  {"role": "system", "content": "Compact cars are sold out."}
]
```

On later requests the model's reply follows the note, which satisfies rule 3.